# Design note: one region, several similar names

This note describes a deployment of Claude Platform on AWS (the Anthropic-operated Claude API accessed through an AWS account) whose workspace is in `us-east-2`. The application connects from a VPC over AWS PrivateLink, and the workspace has a customer-managed encryption key (CMEK). Four strings contain `aws-external-anthropic`, and each has its own job.

| Purpose | Value |
| --- | --- |
| VPC endpoint service name | `com.amazonaws.us-east-2.aws-external-anthropic` |
| Base URL hostname | `aws-external-anthropic.us-east-2.api.aws` |
| cURL `--aws-sigv4` value | `aws:amz:us-east-2:aws-external-anthropic` |
| Service principal in the key policy | `aws-external-anthropic.amazonaws.com` |

**Network.** PrivateLink access uses an interface VPC endpoint created in the workspace's AWS region. Its service name follows the pattern `com.amazonaws.{region}.aws-external-anthropic`.

**Addressing.** Clients do not put that service name in their URLs. The hostname `aws-external-anthropic.{region}.api.aws` is the service's private DNS name. When private DNS is enabled on the interface endpoint, the hostname resolves to the endpoint from inside the VPC, so neither SDK clients nor cURL commands change their base URL.

**Signing.** A cURL request signed with SigV4 passes `aws:amz:<region>:<service>`, with `aws-external-anthropic` as the service. The signing region has to match the URL's region. An error in either field yields only a generic signature rejection.

**Encryption.** CMEK on this platform accepts AWS KMS keys alone; keys from Google Cloud KMS or Azure Key Vault cannot be registered. The key must be single-region and must live in the same AWS account and region as the workspace it is attached to, here `us-east-2`. Its key policy must grant access to the service principal in the table.